Greenhouse MCP is in open beta, as stated on the Greenhouse plugin's listing in the Claude marketplace. MCP stands for Model Context Protocol. The plugin itself offers recruiter workflows on a user's Greenhouse data, such as a daily brief and candidate status, and its configure skill shows which skills a user's MCP access unlocks.